Some fields of a TestDino manual test case, such as tags, may need to be passed as arrays. Whenever the payload for the TestDino MCP server requires arrays, Claude is instructed to supply structured arrays for those fields. This formatting rule is listed among the guidance on creating a case in the TestDino plugin's skill called testdino-manual-tests.